**`crossSessionInbound` in `.claude/settings.json`**

`crossSessionInbound` controls whether a Claude Code session accepts, holds, or refuses messages from other sessions. A stricter value in the project file `.claude/settings.json` applies unless one of three sources also sets the key: the `--settings` flag, a `.claude/settings.local.json` that git doesn't track, or managed settings other than the user-writable Windows HKCU registry. The untracked local file has a further effect: when it sets `accept`, Claude Code ignores the key in both project files. These overrides work from v2.1.361 on.